"Named, not run" is the status given to a business rule when the only tests naming it were skipped or are pending. It appears in the proof produced by Claude Code's Code Modernization plugin, where every critical rule, marked P0, needs a test that names it, actually executed and passed. The same proof withholds a verdict from any test folder lacking code of its own and classes that folder as tooling.